**No notice doesn't mean channel settings are in effect**

A Claude Tag reply in a Slack channel shared across your organization's workspaces uses the organization's default settings whether or not anything in the thread says so. The absence of a warning is no sign that the channel's own configuration has taken over. Claude mentions the defaults only around once a month per channel, through the notice that starts "This channel is open to more than one Slack workspace".